**Q: What am I actually delegating when I set up a time-based loop in Claude Code, and which commands do I use?**

You delegate the trigger, so the loop starts on an interval rather than on your prompt. The summary in the Claude Code article "Loop engineering: Getting started with loops" says this type fits work that happens outside your project on a schedule, and it points to two commands, `/loop` and `/schedule`. A pull request that may get reviews or fail CI is the article's example:

```
/loop 5m check my PR, address review comments, and fix failing CI
```

`/loop` runs on your own computer and stops if you turn it off, while `/schedule` creates a routine in the cloud.